Your event loop keeps one job even after an SDK helper takes over running custom tools for a Claude Managed Agents session: it allows or denies every call marked `ask`. That includes calls to tools under the `auto` permission policy, which can also come back as `ask`. The decision is sent as a `user.tool_confirmation` event. The helper that executes the calls but leaves this decision to you is the session tool runner in the Python, TypeScript and Go SDKs.